A subtitling studio uses one PHP script to have Claude polish captions for two teams, and each team has its own workspace. The API key isn't scoped to one workspace, so the developer has been building a separate client for every job just to change one header.

The Claude API PHP SDK lets each call name its workspace. Pass `workspaceID:` on every `create()` call:

```php
$message = $client->messages->create(
    model: 'claude-opus-5-6',
    maxTokens: 1024,
    messages: [['role' => 'user', 'content' => 'Tidy these captions.']],
    workspaceID: 'wrkspc_...',
);
```

One client can now serve both teams. The alternative is a middleware, a function attached to the client that sets the `anthropic-workspace-id` header for the whole client. The two approaches can coexist: when a call carries `workspaceID:`, that value wins over the header that the middleware would set.